Checking a citation, extracting a clause and auditing defined terms are bounded jobs that Claude can hand off partway through a larger legal task. The helper that takes the job has a separate context window, system prompt and tool access, and it reports back when finished. Anthropic's guide for the legal industry calls these narrowly scoped helpers subagents, and distinguishes them from skills, which instruct Claude on how to perform a task.